**Placing a tunnel in the right workspace**

An organization with, say, a staging workspace and a production workspace should check the sidebar before clicking **New tunnel** in the Claude Console. If staging is selected in the workspace picker, the tunnel belongs to staging; switching the picker to production first puts it there. This behavior is the workspace scoping of MCP tunnels, the research preview feature on Claude Platform that routes traffic to MCP servers on a private network.